**Q: Sandbox runtime, Docker, gVisor, Firecracker: how do they stack up for isolating a Claude Code or Agent SDK agent?**

Each one trades isolation strength against performance cost and operational effort.

- **Sandbox runtime** gives good isolation with secure defaults, adds very low overhead, and has low complexity.
- **Docker containers** are as well isolated as your setup makes them. Overhead is low and complexity is medium.
- **gVisor** reaches excellent isolation when set up correctly, at medium to high overhead and medium complexity.
- **Virtual machines**, such as Firecracker or QEMU, also reach excellent isolation when set up correctly, but overhead is high and complexity is medium to high.

The "excellent" rating for gVisor and VMs holds only with correct setup.